A name, a description and an input schema are enough to declare either a slow tool or a quick one in Anthropic's Python async tool loop example for the Claude Messages API. The quick tool looks like this:

```python
{
    "name": "list_packages",
    "description": "List the packages in the repository.",
    "input_schema": {"type": "object", "properties": {}},
}
```

The slow background tool, `run_tests`, follows the same ordinary custom tool shape, with a required `package` string as input. The one entry in `tools` with a different shape is the `wait_20261101` wait tool beside them.